A standard for connecting agents, a general-purpose coding agent, and a production-ready agent out of the box: by Anthropic's account, all three arrived in the period after late 2024. The connectivity standard was MCP, the coding agent was Claude Code, and the ready-made agent came from the Claude Agent SDK, which Anthropic launched. The company gave this summary on January 22, 2026, as background in its article on Agent Skills, "Building agents with Agent Skills: Equipping agents for specialized work."